During a vendor outage, employees at a small publishing house kept asking Claude to find meeting rooms and got no clear answer. Ingrid, the office's part-time developer, wants the next outage handled better. The tool involved is `find_available_rooms` on the company's MCP server, the program that gives Claude its tools, and it relies on a booking API.

While that API is down, the tool fails no matter what Claude changes, and the employee can't repair it either. When neither Claude nor the person using Claude can fix an MCP tool failure, the error message should tell Claude what to pass on to the person:

```plaintext
The booking API isn't responding. Tell the staff member to try again later.
```

The message still has both required parts: what went wrong and what to do next. Here the next step is to inform the employee, since no corrected call exists.